Two colleagues at a film post-production house compare screens. One can select the private connection to the shot-tracking server when setting up an agent, and the other, working in a different workspace, can't find it in the list.

The agent MCP server picker filters what it shows. For MCP tunnels on Claude Platform, a research preview, it lists a tunnel only when both conditions hold: the tunnel is in the session's workspace, and it has at least one active certificate.

For the second colleague, the fix is to open the session in the workspace the tunnel was created in. Had the tunnel been missing from the picker in that workspace too, the certificate condition would be the cause, and registering a CA certificate for the tunnel would make it appear.